**Allowing or refusing a waiting tool call in Ruby Managed Agents code**

Once a Claude Managed Agents tool call is paused for a decision, the session needs two things from your Ruby program: which call you mean, and your verdict. Identify the call by passing the tool-use event's own `id` as `tool_use_id`, and give the verdict as the string `"allow"` or `"deny"` in `result`. Both fields travel in an event of type `user.tool_confirmation`, posted with `client.beta.sessions.events.send_`.

```ruby
# event: the paused agent.tool_use or agent.mcp_tool_use event
client.beta.sessions.events.send_(
  session.id,
  events: [{type: "user.tool_confirmation", tool_use_id: event.id, result: "deny"}]
)
```